An architect named Goran stores drawings and project notes in folders on his workstation, and much of his day is spent in programs installed on that machine. Linking Claude to online services does not reach any of it, and he wants to know what does.

Desktop extensions are the answer, and the Claude desktop app supports them. They are locally installed, and they provide access to local file systems, browsers, and native applications. That list matches Goran's situation: his folders are part of the local file system, and his installed programs are native applications.

They differ from web-based connectors such as Google Drive and Slack, which work on web, desktop, or mobile. To use desktop extensions, Goran works in the Claude desktop app and installs the extensions locally.